**Which beta and version values go with a vault credential delete?**

*I know the vault endpoints in the Claude API are beta, but I can't remember what to put in the beta header when deleting a credential. And which API version goes with it?*

Anthropic's example requests for the Delete a Credential endpoint pair these two headers:

```
anthropic-version: 2026-10-21
anthropic-beta: managed-agents-2026-04-01
```

The beta value is `managed-agents-2026-04-01`, and the version value is `2026-10-21`. That same pair appears in all three examples: the call to `api.anthropic.com`, the one for Claude Platform on AWS, and the one for Google Cloud (Anthropic managed). What changes between those platforms is the URL and the way the request authenticates.